The ad-manager skill in Anthropic's Small Business plugin gives a four-part structure for local service ads. First, say who the ad is for in their words: "Bergen County homeowners" beats "valued customers." Second, name the actual problem specifically: "AC quit in the middle of a heat wave" beats "HVAC issues." Third, say what happens next, as a real, small step. Fourth, include one call to action, not three.